**Q: Where would the target's own suppliers or customers land in a list made with the buyer-list skill from anthropics/financial-services? And what about a big company that is buying its way into the space?**

A: Both are strategic acquirer categories in the buyer-list skill of the Investment Banking plugin. Customers or suppliers that could integrate vertically are called vertical integrators. Their rationale for buying is supply chain control, margin capture and strategic lock-in. Large companies building a platform in the space through M&A are called platform builders, and their rationale is a tuck-in acquisition or filling a capability gap. The skill's other two strategic categories are direct competitors and adjacent players.